"Just switch to the bigger model and dial it down," a colleague tells the developer of a genealogy tool that extracts family relationships from old parish records through the Claude API. She wonders whether to ship that change without testing.

The advice has evidence behind it: a stronger Claude model at lower effort is frequently the cheapest configuration. Its scope is limited, though. The pattern was measured at list prices, on ordinary-sized tasks, and it depends on the benchmark. Nothing guarantees that parish records behave the same way.

A model × effort staircase walk checks the pattern instead of assuming it. She arranges model tiers as rows and effort levels as columns, sets a minimum quality score in advance, and begins at the top-left cell, the strongest tier at low effort. Her own eval, the scored set of records, then shows whether that cell or another is the cheapest one that passes.